From an average of 21 per month to 88: that was the jump since April 2025 in STI (sexually transmitted infection) consultations among under-18s at three health facilities, a level more than four times higher. After looking into it, the health team attributed the trend to greater awareness of and access to its youth-friendly services, meaning young people who would not previously have sought care were coming forward. The finding validated the team's modified youth outreach. It was flagged by the dashboard that the International Rescue Committee built with Claude.